**Forks and non-fork subagents in Claude Code: starting context**

A fork in Claude Code is a subagent that begins with everything its parent conversation already has: the full conversation history, the same system prompt, and the same tools. A non-fork subagent begins differently. Its context is fresh and holds the prompt passed to it, and its system prompt and tools come from its own definition file, filtered for background runs. A fork is therefore a continuation of the current conversation, while a non-fork subagent is a separately defined worker that does not receive the earlier messages.